The test suite for a marina's berth-holder assistant has a failing assertion. It disconnects a user profile with several Claude connections, hits an error, tries again, and expects the second reply to name every connection. Some are missing.

The expectation is what's wrong. In Claude Platform OAuth (currently a Beta Service), a `503` from the revocation endpoint means the request didn't finish, and nothing is rolled back: whatever it ended stays ended. The retry, sent with backoff, the same parameters, and a new client assertion (the JWT that authenticates the app), finishes the remainder. Its list leaves out connections the earlier request already ended, so it might show just one:

```json
{
  "revoked_connection_ids": ["ocon_01HV9Z"]
}
```

The test should accept a shorter list from the retry, and it shouldn't treat an absent ID as evidence that the connection is still active.